A tweaked system prompt or an added tool does not call for a second agent in Claude Managed Agents. The existing agent is edited in place, and each edit that alters it yields a new version under the same ID. Reproducible runs come from pinning: a session created with `{type: "agent", id, version}` uses exactly that version of the configuration. The request that makes the edit is `POST /v1/agents/{id}`. For an agent managed with `ant apply`, the file is edited and the command re-run, since an outside update makes the next `ant apply` refuse to run.